# How to set up the Compliance API in a standalone Claude Console organization

These steps apply to a Claude Console organization on the Claude API that has no parent organization. Eligible standalone organizations of this kind have self-service access to the Compliance API, as Claude Enterprise organizations do. In the Claude Console, the role that setup requires is organization admin.

1. **Turn on the API.** As an organization admin, open the Compliance page at `platform.claude.com/data-controls/compliance` and switch on the **Compliance API** toggle. The change applies immediately.
2. **Create a new Admin API key.** Go to the Admin keys page at `platform.claude.com/keys/admin-keys`. The key begins with `sk-ant-admin01-...`. It is the key type used for the Admin API, and in the Compliance API it reaches the Activity Feed and Safety Cases. Safety Cases access requires that the Safety Cases API be available at the time you create the key.
3. **Store the key as you would a production database credential.** Put it in a secrets manager. Keep it out of source control and out of SIEM forwarder configuration.

If step 1 fails because the **Compliance** page returns a page-not-found error, or the page has no **Compliance API** section, verify two things: your role is admin, and the organization has no parent organization. When both are true and the problem remains, the organization might not be eligible for self-service enablement. Your account team or Anthropic support (`support.claude.com`) is the next contact.